A circuit-board training app wants each component's location as a fraction of the photo, so that labels scale on any screen. Its first prompt asked Claude for values between 0 and 1000, and the labels wandered. Claude works best with absolute pixel coordinates and does poorly when asked for normalized ones.

Resize the photo yourself to fit the model's limits, send it to the Claude API, and request pixels explicitly: "Return the center of the fuse as `[x, y]` in pixel coordinates." Those values apply directly to the image you sent. Compute the fractions in your own code:

```python
sent_width, sent_height = 1456, 819  # the image that was uploaded
fx, fy = x / sent_width, y / sent_height
```

The divisor matters. Use the sent image's dimensions, not the original photo's, and not the padded ones (Claude pads the bottom and right edges up to a multiple of 28 pixels).